The Claude in Chrome connector links the Claude Desktop app to the browser extension that lets Claude act on websites (paid plans only). To connect it:

1. Click your initials in the lower left corner and select "Settings."
2. Find Claude in Chrome in the list and click "Configure."
3. Toggle the connector on, then download and install the extension if you haven't already.

After these steps, Claude in Chrome appears in the "Connectors" drop-down on your chats. It is disabled there by default, so you have to enable it manually for each conversation.